Caching hints in the Model Context Protocol (MCP) specification, version 2026-07-28, are mandatory on results with `resultType: "complete"` from six operations. Servers MUST include them for:

- `server/discover`
- `tools/list`
- `prompts/list`
- `resources/list`
- `resources/templates/list`
- `resources/read`

The requirement does not extend to interim results. A result with `resultType: "input_required"`, which belongs to the multi round-trip requests mechanism, is not cacheable and carries no caching hints.